Under Anthropic's policy for handling government requests for user information, Anthropic may reject a request because of how it is scoped or worded. The policy names two grounds for this: the request is overly broad, or the request is vague. Its wording is that Anthropic "may" reject such requests, so rejection is an option that Anthropic keeps rather than a guaranteed outcome for each broad or vague request.